The thinking titles header, `thinking-display-titles-2026-12-01`, is a beta header that a HIPAA-enabled organization cannot send to Claude's Messages API. A request from such an organization that carries it returns a 400 error. Thinking titles give an application a short status line to display while Claude reasons before answering, and they are not HIPAA eligible. The exclusion is narrow: thinking itself, used on `/v1/messages` with the `thinking` field, has the HIPAA status Eligible. Only titles are carved out.